**Paying less to compare two prompts**

A team wants to know whether a new system prompt helps its Claude app, but the projected bill for the eval exceeds what it will spend. It has three options, known as cost levers. It can keep only the inputs that tell the variants apart (trimming to the discriminating cases), have a less expensive model do the grading (a cheaper judge), or cache more aggressively than the current setup does.